**Q: Our users complain that the coding agent just dives in and starts running tools without saying what it's about to do. We're on Claude Opus 5.6. How do we get it to explain itself first?**

In agentic coding, Claude Opus 5.6 can begin calling tools before it tells the user its plan. Ask for the plan explicitly by adding this to your system prompt:

```text
Before you start, tell the user in a sentence or two what you plan to do. While you work, give the user a short update alongside your next tool call whenever you start a major new part of the work, change your plan, or launch something slow.
```

The first sentence requests the upfront plan. The second requests short progress updates during the work, delivered alongside tool calls.